# Choosing Between SDK Tracing, API Tracing, and Both

Claude Platform offers OpenTelemetry tracing in two forms: SDK tracing from the Anthropic SDK and API tracing from the Claude API. You can use either one or combine them. These questions help you decide.

**Do you only need the basics?** Either form works. Each one captures Messages API requests, Message Batches API requests, Sessions API requests, and token usage.

**Do you need to see work that the Claude API performs?** Choose API tracing. It alone captures each model run within a request, Managed Agents turns, server tools run by the API, and MCP connector tools run by the API. SDK tracing records none of these four.

**Do you need client tools or other SDK requests?** Choose SDK tracing. Client tools run by the tool runner, tools in a self-hosted sandbox, and other SDK requests such as file uploads appear only there. API tracing does not record them.

**Do some callers not use the Anthropic SDK?** Choose API tracing. SDK tracing is limited to clients that use the Anthropic SDK, whereas API tracing covers any client, the OpenAI SDK included.

**Did you need items from both lists?** Set up both. A span is one step in a trace, and with both forms in place a request's SDK spans and API spans appear together in a single trace. The combination captures everything that either form captures.

API tracing, alone or combined, is supported on the Claude API, Claude Platform on AWS, and Claude Models on Google Cloud (Anthropic managed).